**Q: Range, date, pattern, enum checks in clinical-note-extract: what does each one add to the record?**

The validation step of the clinical-note-extract skill in anthropics/healthcare dispatches on `check.kind`, the type of check the schema sets for a field. A `range` check compares `value` with `[min, max]` and `unit` with `check.unit`, then attaches `range_flag`. A `date` check confirms that the value parses as a date and attaches `date_ok`. Both `pattern` and `enum` checks test for a match and attach `check_ok`. A field with no check, or with a kind that validation has no branch for, gets nothing attached from this part of validation.